**Test setup: Anthropic couldn't run the test**

**Test setup** is the Claude Console check for an Amazon S3 bucket that you connect as customer-owned storage for Enterprise Frontier Safeguards (EFS), which is in beta. It can report that Anthropic couldn't run the test. Run the test again in a few minutes. If the same message keeps showing, tell your Anthropic account team.